The lawyer chooses what happens after an open source license review. To support that choice, the review ends with a decision tree of next steps, built per `## Outputs` in the plugin's CLAUDE.md and tailored to the findings at hand. Its five default branches are draft the X, escalate, get more facts, watch and wait, and something else, and Claude may adapt them because they are only a starting point. This closing step is defined in `/ip-legal:oss-review`, a skill in the ip-legal plugin of Anthropic's claude-for-legal GitHub repository.